**Can a CA whose fingerprint nobody saved explain an extra certificate on our Claude Enterprise MCP tunnel after a leak?**

It can account for one certificate, whether the certificate authority (CA) is old or new, but only when all three conditions hold:

1. A case for listing another CA applies: a failed or unfinished replacement, a lost CA or a return to the old CA where a proxy might still serve the other certificate, or an install that has ever connected printing nothing or a fingerprint missing from **Certificates**.
2. A running proxy might still serve that CA.
3. You have no record of its fingerprint.

With all three true, the Owner revokes no certificate on the tunnel, contacts your Anthropic account team, and still checks the tokens.